# How to create a BigQuery table and add columns later

This procedure follows the endpoint reference in the bigquery-api skill, part of the bigquery plugin in Anthropic's `anthropics/claude-tag-plugins` repository. Paths are relative to `https://bigquery.googleapis.com/bigquery/v2`, and `{p}`, `{d}` and `{t}` stand for project, dataset and table.

**1. Describe each column as a schema field.** A field has the keys `name`, `type`, `mode`, `description` and `fields`. The `mode` is `NULLABLE`, `REQUIRED` or `REPEATED`.

**2. Pick a type.** The reference lists fifteen: `STRING`, `INT64`, `FLOAT64`, `NUMERIC`, `BIGNUMERIC`, `BOOL`, `BYTES`, `DATE`, `DATETIME`, `TIME`, `TIMESTAMP`, `GEOGRAPHY`, `JSON`, `RANGE` and `RECORD`. No array type appears in that list, because any type becomes an array when its field has `mode: "REPEATED"`. A struct is a `RECORD` whose members go in the nested `fields` list.

**3. Send the create request** to `POST /projects/{p}/datasets/{d}/tables`:

```json
{
  "tableReference": {...},
  "schema": {"fields": [
    {"name": "ts", "type": "TIMESTAMP", "mode": "REQUIRED"},
    {"name": "a", "type": "STRING", "mode": "NULLABLE"},
    {"name": "b", "type": "INT64", "mode": "NULLABLE"}
  ]},
  "timePartitioning": {"type": "DAY", "field": "ts"},
  "clustering": {"fields": ["a", "b"]}
}
```

This body partitions the table by day on `ts` and clusters it on `a` and `b`. If you want a view, leave out `schema` and set `"view":{"query":"...","useLegacySql":false}` in its place.

**4. Add columns with a partial update.** Call `PATCH /projects/{p}/datasets/{d}/tables/{t}` and send a superset schema, meaning all the existing fields plus the new ones. For the table above, the schema in the request would still contain `ts`, `a` and `b` alongside the added field.